**Q: Claude Code is in the middle of running something in the foreground. Is there a shortcut to push it to the background?**

There are two. Press Ctrl+B, or use the chord Ctrl+X Ctrl+B, which means Ctrl+X followed by Ctrl+B. Both are default keys for the `task:background` action, which backgrounds the current task.

That action belongs to the `Task` context. In Claude Code's keybindings, a context is the situation in which a group of bindings applies, and `Task` covers the time when a task is running in the foreground. If you want a different key, run `/keybindings` to create or open `~/.claude/keybindings.json`, add a block with `"context": "Task"`, and map your keystroke to `task:background`. Claude Code applies the edit without a restart.